**I saw something called Qualia Connect in the Claude marketplace. What is Qualia Connect, and who actually uses it?**

According to the Qualia Connect plugin's listing in the Claude marketplace, Qualia Connect is where real estate agents, lenders and other parties to a closing work with their title company. Those are the people the listing names as its users, and the title company is the party they work with there. The listing carries the tagline "Your closings, in conversation." The plugin itself is the piece that links an assistant to a person's Qualia Connect account, so that the work done with a title company can be handled by talking to the assistant.